Designing a database table to mirror Claude's website rules, a PHP developer at a moving company needs to know which columns to create. The rules are domain entries in the Claude Tag API, a beta for Claude Enterprise organizations only. A response repeats the `match` and `action` objects that define the rule and adds several fields.

`id` starts with `apr_` and suits the primary key. `bundle_id` holds the ID of the Bundle that owns the entry. `type` needs no column if the table stores only domain entries, as it is always `bundle_domain`; Java exposes it as `_type()`. The boolean `read_only` is `true` for a read-only entry.

Two RFC 3339 timestamps record when the entry was added and last changed: `created_at` and `updated_at`. In PHP and Java they are `createdAt` and `updatedAt`, and in C# and Go `CreatedAt` and `UpdatedAt`. PHP spells the other two renamed fields `bundleID` and `readOnly`.